# How to prototype a Claude calendar agent with hardcoded tool results

You can exercise Claude API tool use before any calendar service is connected. Anthropic's tool-using agent tutorial does this in Python with `claude-opus-5-6`.

**1. Offer a read tool beside the write tool.** Put this definition in the same `tools` array as `create_calendar_event`, which lets Claude look at what is already booked before it adds an event:

```python
{
    "name": "list_calendar_events",
    "description": "List all calendar events on a given date.",
    "input_schema": {
        "type": "object",
        "properties": {"date": {"type": "string", "format": "date"}},
        "required": ["date"],
    },
}
```

Its only parameter, `date`, is mandatory.

**2. Write one function that stands in for both tools.**

```python
def run_tool(name, tool_input):
    if name == "create_calendar_event":
        return {"event_id": "evt_123", "status": "created", "title": tool_input["title"]}
    if name == "list_calendar_events":
        return {"events": [{"title": "Existing meeting", "start": "14:00", "end": "15:00"}]}
    return {"error": f"Unknown tool: {name}"}
```

A name that matches neither branch produces an `error` dict.

**3. Feed it from the response.** Claude requests a tool through a `tool_use` content block. In the Anthropic Python SDK, pass the block's `.name` and `.input` as the two arguments of `run_tool`. Copy its `.id` into the `tool_use_id` of the `tool_result` block that you send back, and set that block's `content` to `json.dumps(result)`.

**4. Drive it with a loop.** A script with one request and one follow-up assumes a single tool call. Scheduling can take more, such as creating an event, reading the confirmation and creating a second one. Use an agentic loop, which keeps running tools and returning results while `stop_reason` is `"tool_use"`. The number of passes, one or several, depends on how `claude-opus-5-6` divides the task, and your code needs no count beforehand.